**Q: Why is ncr-writeup so strict about citations?**

The ncr-writeup skill in Anthropic's Claude for Manufacturing plugin gives two reasons in its requirement-citation reference. The first is frequency. The reference calls a missing requirement citation "the single most common way a nonconformance record is written badly." The second concerns the reader. According to the reference, a quality manager reads the citation before reading anything else in the nonconformance report (NCR), and that makes the field worth being strict about. The citation names the specific requirement the part failed to meet, and the reference's title describes it as "the field the whole chain gates on."